**Sometimes I abandon a Claude tool loop partway through and never go back to it. Is there cleanup I should be doing?**

Yes, call `close()` on the runner. In the Claude Python SDK, `client.beta.messages.tool_runner()` returns a runner that loops between Claude and your tools. When you stop one that you won't resume, do this:

```python
runner.close()
```

With OpenTelemetry tracing on, that call also ends the `anthropic.messages.tool_runner` span, the INTERNAL span covering the whole loop, whose duration is the end-to-end latency of the question. The advice applies to runners you are finished with, not to ones you plan to pick up again. SDK tracing is in beta, and the span name can change between versions.